**`originValidation`**

`originValidation` is Express middleware imported from `@modelcontextprotocol/express`. The TypeScript MCP Apps example server, which exposes a Model Context Protocol server over HTTP, calls it with the list `["localhost", "claude.ai"]`. Browser requests from any site other than those two are rejected. In that server it is applied after `cors()` and before `express.json()`.

```typescript
import { originValidation } from "@modelcontextprotocol/express";

expressApp.use(originValidation(["localhost", "claude.ai"]));
```